Juno's automatic symptom tracking is built with Claude Haiku and takes the place of a manual logging form. Recording a symptom as a five out of ten, with a time and probable cause, is a structured chore that patients tend to abandon, according to the Juno case study. Juno, a health assistant for chronic illness, reads that information from the conversation instead. It learns each person's baseline way of speaking and infers how bad a day is from the words they use.